A queue checked each working day is the right destination for alerts at some companies: Anthropic asks them for no 24/7 coverage and gives them days rather than hours. Other companies have 48 hours to respond to Anthropic's alerts and 7 days to report back, and those among them that applied in the Verification Portal need a security contact reachable 24/7 for the alerts. The stricter terms apply if your company confirmed the program requirements on accepting the terms of Enterprise Frontier Safeguards, which is in beta. The lighter ones apply if it didn't.